**Half my team doesn't use Claude, and our notes are scattered across Notion and Google Drive. I'm guessing Docfarm can still work for us?**

Going by Docfarm's listing in the Claude marketplace, that guess is right. The plugin lets a user invite teammates via email, and those teammates can view, comment on or edit documents from any AI agent they use. For the scattered notes, the listing says data can be pulled directly into docs from Notion, Google Drive, Dropbox, Granola, Wispr Flow or other sources. Notion and Google Drive are both named explicitly.